# Sorting fallback credit outcomes for an alerting dashboard

Teams that use the fallback credit beta on Claude Platform, which spares a retry on another model from paying to cache a refused conversation twice, can monitor it through `usage.fallback_credit`. Of the betas that return tokens, only `fallback-credit-2026-07-01` provides this outcome object.

**Count each response once.** A stream carries the object in `message_start` and repeats it in the final `message_delta`, so a collector that records both events doubles its totals. The object covers that one response and says nothing about earlier attempts.

**Route by `reason`.** This Python function covers the reasons tied to the choice of model and those that need no action:

```python
def triage(reason: str) -> str:
    if reason == "invalid_target_model":
        return "alert: choose a permitted fallback model"
    if reason == "variant_fields_present":
        return "alert: drop the fields in remove_to_redeem"
    if reason in ("reprice_unavailable", "not_enabled"):
        return "log only"
    return "review"
```

`invalid_target_model` says that the retry's model isn't a permitted fallback model for this refusal. `variant_fields_present` says that the fallback model doesn't accept some of the settings, and `remove_to_redeem` names the fields to take out. Both leave room for a corrected retry while the token's 5 minutes last, so the alert should reach code that can resend quickly.

`reprice_unavailable` and `not_enabled` record a request that was served without credit. They show up in either redemption mode, `strict` or `best_effort`, and the request needs no change.

**Skip one panel.** A chart for `continuation_excluded` would stay empty. That reason isn't returned, because continuing a response for a request that can't be continued is a 400 error under both modes. Those cases belong with the 400 error counts.